Incognito chats do not show up when a user looks back at a month of working with Claude. The same holds for any conversation that used a health integration or drew on the user's linked accounts in Personal Finance. Anthropic's Claude changelog lists these among the conversations excluded from Claude's monthly recap, the feature that presents how a person works with Claude each month.